**Q: Where do we change how long Claude Tag sessions are kept? I looked all over the Claude Tag admin page.**

That setting is on a different page. It is called Retention period for Claude Tag sessions, and it sits under Organization settings > Data and privacy, at `claude.ai/admin-settings/data-privacy-controls`. The Claude Tag admin page at `claude.ai/admin-settings/claude-tag` covers access, behavior, and restrictions for channels instead.

On the Enterprise plan, two kinds of people can change the retention period: an Owner, or a member whose custom role sets Privacy to Can manage. If you are neither, ask someone who holds one of those roles to adjust it.